An agency that builds chatbots for car dealerships keeps a shared calendar of the days when models stop working. One engineer fills it from Anthropic's published dates and applies each date to every client, although the clients reach Claude through different clouds.

A single calendar gives wrong dates for some of them. Anthropic's deprecation statuses (retiring soon) and retirement dates (no longer available) apply to four platforms:

- the Claude API
- Claude Platform on AWS
- Claude Models on Google Cloud (Anthropic managed)
- Microsoft Foundry

Amazon Bedrock and Claude Models on Google Cloud (Google managed) set their own schedules. The cloud vendor's name is not enough to decide: AWS and Google Cloud each have one offering on Anthropic's schedule and one on its own. The engineer records the exact offering for each client and tracks Bedrock and Google-managed clients on separate calendars.